The Claude GitHub App, found at github.com/apps/claude, is installed as one step of `/install-github-app`, the Claude Code command for quick setup of the Claude Code GitHub Action. The app's page opens in your browser, where you install it and give it access to your repository. Installing it grants the app several permissions. Afterward, go back to Claude Code and press Enter to continue.